Zapier for Home Services, a Claude marketplace plugin, is not limited to Jobber, Housecall Pro and ServiceTitan. Its listing says that it also works through Zapier with five more tools: JobNimbus, ServiceM8, Workiz, CompanyCam and QuickBooks Online. On the lead side, the plugin takes in leads from five places, namely Yelp, Angi, Thumbtack, CallRail and Facebook Lead Ads.